The header alone is enough to trigger the failure: when an organization is HIPAA-enabled, the Claude API returns a 400 error for any request that includes `thinking-display-titles-2026-12-01`. Fixing it takes two changes, since `"titles"` also fails without the beta: drop the header, and use a different `thinking.display` value. The reason for the error is that the feature behind the header, thinking titles (beta status lines streamed by the Messages API during reasoning), is not HIPAA eligible.